**Testing whether the proxy is at fault**

Tom handles IT support for a small design agency. A developer there can't get any reply from Claude Code: each turn ends in a 400 error reading `role 'system' must precede an 'assistant' message`. The agency routes requests through a proxy configured with the `ANTHROPIC_BASE_URL` environment variable, and Tom needs to know where the fault lies.

Two checks narrow it down. First, because the error repeats on every turn behind a proxy or gateway, the developer connects without the proxy. That confirms whether the proxy is the origin of the refused system message, and Tom then reports the error to whoever operates it.

Second, the developer runs `/clear` to start a fresh conversation. If the same error comes back in the new conversation, the cause is on the request path between Claude Code and the API, not in the saved conversation.